**Four benefits of environment inspection**

Environment inspection, which lets Claude observe the results of its actions, improves an agent built with the Claude API in four ways:

- **Better progress tracking:** Claude can gauge how close it is to completing a task.
- **Error handling:** unexpected results can be detected and corrected.
- **Quality assurance:** output can be verified before a task is considered complete.
- **Adaptive behavior:** Claude can adjust its approach based on what it observes.